**What terms cover the per-customer credentials in Claude's Linked billing, and can the API shift under us?**

It can. Those credentials are issued through Claude Platform OAuth, which is a Beta Service, meaning prerelease software. Anthropic provides it under your agreement with Anthropic, such as the [Commercial Terms of Service](https://www.anthropic.com/legal/commercial-terms), and under the [Service Specific Terms](https://www.anthropic.com/legal/service-specific-terms). While the beta lasts, endpoints, parameters, and behavior can all change, and the service might not be suitable for production use. In practice, the code you write to send a customer's OAuth access token to Claude, or to refresh it, may need revisiting as the beta evolves.